Andre runs a two-person startup and watches usage closely. He likes the idea of a security check on every file Claude Code writes, but he fears that hundreds of edits a day would add cost and bury the conversation in repeated warnings.

The per-edit check in the security-guidance plugin avoids both. When Claude writes to a file, the plugin scans the new content for known risky patterns. It is a pattern match with no model call, so this layer adds no usage cost. Each warning fires once per pattern per file per session, so five uses of `eval(` in one file produce a single warning.

The check does not block the write. It runs after the edit lands and appends the warning to Claude's context for the next step. The plugin's end-of-turn and commit reviews are separate layers that do use a model.